Reformatting a document into markdown syntax takes one short command in the document-management server that Claude Academy uses as a Model Context Protocol (MCP) example. The user enters `/format doc_id`, where `doc_id` stands for the id of the target document. Behind the command is an MCP prompt, meaning instructions written in advance by the server's author, and that prompt is defined with the name `format`.